# Decision guide: is it a Claude Security plugin vulnerability?

The Claude Security plugin for Claude Code scans a repository for vulnerabilities and can suggest fixes as patch files. Its security policy defines one category of report as in scope and three as out of scope. These questions sort a problem into the right one.

**Does the flaw sit in code that ships as the plugin?**
If it is in the plugin's scripts, its workflow, its skills, its agent definitions or its hooks, it is in scope. This is the only in-scope category.

**Is the complaint about what a scan said, or failed to say, about your code?**
Findings about the scanned code are out of scope. The policy describes the scan as "best-effort by design", and so a vulnerability that it misses in your code counts as a quality issue, not a plugin vulnerability.

**Is it about how Claude models themselves behave?**
Jailbreaks and harmful content are the policy's examples here. They are not treated as plugin vulnerabilities, but they still have a destination: Anthropic's responsible disclosure channel, which takes plugin reports, routes these as well.

**Did the problem start with a hostile repository?**
Anything downstream of a hostile repository is out of scope. The reason is the plugin's trust model, meaning its stated assumption about what it can rely on: "The code you scan is trusted." The plugin makes no attempt to stop a hostile repository from influencing a scan.

| Problem | Status under the policy |
|---|---|
| Flaw in scripts, workflow, skills, agent definitions or hooks | In scope |
| Scan findings about your code, including misses | Out of scope (a miss is a quality issue) |
| Behavior of Claude models | Out of scope (same channel routes it) |
| Effects of a hostile repository | Out of scope (trust model) |